The (+) button in the Claude.ai chat bar lets a user browse their files and add them to a conversation. For statistical verification, that means selecting the manuscript and the data files Claude should analyze. The button is one of two methods; the alternative is to drag the manuscript and any additional data files and drop them into the chat box area.